The `tres-tx-story` skill in the TRES Finance plugin for Claude Code checks that each arrow label fits before drawing. The label is built as shown, and its pixel width is estimated as its character count times 7.

```
label = amount + " " + symbol
```

Available space is the arrow's x-span minus a 20px safety margin. The left gap (wallet to contract) spans 112px and allows at most 13 characters, while the right gap (contract to wallet) spans 96px and allows 11. A label that is too wide has its amount abbreviated to 1 significant figure, or is cut to the symbol alone if it still does not fit.